Ten Azure workloads in one Microsoft Entra tenant do not need ten audience registrations to federate with the Claude API. They all ask Entra for tokens for the same audience, which a single app registration represents. Create it once and store the ID that the command returns:

```bash
APP_ID=$(az ad app create --display-name claude-api-federation --query appId -o tsv)
```

To make the audience resolve in the tenant, follow up with a service principal from `az ad sp create --id "$APP_ID"`.